# How to detect a stopped agent in an async tools session

With async tools enabled on a Claude Managed Agents session (beta), the agent makes tool calls from short scripts and keeps working while they run. A refusal or an error can stop the agent while those scripts remain open, and the scripts can hold the session in `running`. A client that used to check one field needs to look in more places.

1. **Keep reading `stop_reason` on idle events.** It remains part of the picture, but it isn't enough alone.
2. **Read `stop_details` on the same idle events.** Field names vary by SDK language:

| SDK language | Reason field | Details field |
| --- | --- | --- |
| Default naming | `stop_reason` | `stop_details` |
| Java, PHP | `stopReason` | `stopDetails` |
| C#, Go | `StopReason` | `StopDetails` |

3. **Handle `session.error` events.** Read them together with the idle events to catch refusals and failed turns.
4. **Don't build on `agent.message`.** Some of the agent's text may come with no such event, so logic that expects one for everything the agent writes is unreliable.
5. **Stay on the stream.** Waiting for a webhook is not a dependable way to discover tool calls. Keep an event stream open, or list events for `running` sessions as well. If the connection drops, go back over earlier events after reconnecting and answer the calls made in your absence.

Noticing a stop matters for cost. After a refusal or error halts the agent, session runtime continues to accrue while open scripts work, and it can also accrue while the server has those scripts paused.